An organization may want Claude Tag to act as a service account for some Google Cloud work and as the federated identity for other work. That doesn't take a second provider in Google Cloud. The admin creates two connections and, if both go in one bundle, keeps their **Allowed hosts** free of any shared host. Under that rule, both connections can point to the same workload identity provider.